**Decision Guide: Do You Need Matter Workspaces in ai-governance-legal?**

The ai-governance-legal plugin, part of Anthropic's claude-for-legal repository on GitHub, includes a matter-workspace skill. It is a thin file-management layer that keeps each client or engagement's context separate so that nothing leaks from one matter into another. Whether it is useful depends on how many clients you serve.

**If you are in-house with one client,** you do not need it. Matter workspaces are off by default, and the plugin works from practice-level context automatically. That context lives in the practice-level `CLAUDE.md`, the plugin's practice profile.

**If you are in private practice,** as a solo practitioner or at a small or large firm, you are the intended user. Workspaces turn on when you select a private-practice setting in the cold-start interview, the plugin's first-run setup.

**If you invoke the skill and learn that workspaces are off,** nothing has broken. When `Enabled` is `✗` under `## Matter workspaces` in the practice-level `CLAUDE.md`, the skill does not run, and it tells Claude not to raise an error, since that state is the expected one for in-house users. Claude is directed to explain that workspaces are off and to point out the remedy for people who do work across multiple clients.

**If you were configured as in-house but serve several clients,** there are two routes. One is to repeat the setup and choose a private-practice setting:

```
/ai-governance-legal:cold-start-interview --redo
```

The other is to edit the `## Matter workspaces` section of the practice-level `CLAUDE.md` directly.